**Q: I figured `clear_at` takes a turn count or a timestamp, so I could expire an instruction after three turns. How do I format that?**

It takes neither. In the Claude Messages API, `clear_at` on a `role: "system"` message accepts one of two strings:

- `"never"` is the default. The message renders, meaning the model receives its text, at its position on every request that includes it.
- `"next_user_message"` makes the message turn-scoped. Its text renders only while no `role: "user"` message comes after it in `messages`.

Omitting the field gives the `"never"` behavior. To have an instruction seen on several turns and then stop, append a new turn-scoped copy for each turn that needs it. Turn-scoped messages are in beta and require the `mid-conversation-system-clear-at-2026-08-21` beta header.